A sailing school runs its lesson-planning agent with Docker Compose and wants instructors to upload tide charts. The volunteer who maintains it has a habit of resetting the stack with `docker compose down -v`.

Self-hosted Claude Managed Agents can keep such uploads in the stack's `files` volume through the Files API, which is in preview and off until a file store is set. The host needs 1 GiB of memory to spare. With that confirmed, this setting goes in `compose.config.yaml`:

```yaml
files:
  store: {backend: directory, directory: {path: /srv/files}}
```

Next comes a restart of the server and the sandbox service, done after clients are stopped, no session is `running`, and idle sandboxes have had time to save their memory store files.

The reset habit has to end once uploads begin: `docker compose down -v` deletes the `files` volume and every file in it, tide charts included.